Two teams at a publishing company ask their platform administrator, Chen, whether the Claude API can remember their instructions to cut costs. One runs an editing assistant that fires requests all day with the same tools and system prompt. The other generates a report once a week.

Prompt caching, which stores repeated content so that follow-up requests can read it, suits the first team. It is most effective when tool schemas are consistent across requests, system prompts are stable, and the application makes multiple requests with similar context.

The weekly report is a poor match. The default cache lasts 5 minutes, refreshed on each use, and the longer option is 1 hour at additional cost, so either would expire long before the next run. Chen explains that the feature is designed for relatively frequent API usage and does not serve as long-term storage.